A security review may ask whether Anthropic possesses any key or token that opens your self-hosted Claude Managed Agents server. It does not, and it also issues none. Every accepted credential traces back to you, to your identity provider, or to the server itself. The server-made group includes the token that accompanies each piece of work given to a worker, the program that runs the agent's shell and file tools.